**`POST /v1/organizations/service_accounts` (Claude API, beta)**

`POST /v1/organizations/service_accounts` is the Create Service Account endpoint, one of the beta organization endpoints of the Claude API. Its full URL is `https://api.anthropic.com/v1/organizations/service_accounts`. A successful call adds a service account, which is a named non-human workload identity, to the caller's own organization and returns it as a `BetaServiceAccount` object. Callers authenticate with an OAuth access token that carries the `org:admin` scope, because the endpoint does not accept Admin API keys.